When a Claude Code session gets as far as the API client without any credential, the resulting error lists what was expected (one of `apiKey`, `authToken`, `credentials`, `config`, or `profile`) and opens with the words `Could not resolve authentication method`. The same string can also turn up in a debug log. An interactive session, a `claude -p` run, or an Agent SDK run may show `Not logged in` while its debug log contains the longer message. In that situation the recovery steps for `Not logged in` apply, for example running `/login` or confirming that `ANTHROPIC_API_KEY` is exported in the shell that launched `claude`.